**Sending people to our own request form**

*We already have an internal page for budget increases. Could Claude Desktop point people there when they run out, instead of leaving them stuck?*

In Claude Desktop 20.24353.0 or later, set `usageLimitRequestUrl` to your page's address. The app then shows a **Request more** button that opens your page when a user reaches a Claude apps gateway's spend limit or the token limit and can't ask for more in the app.

Order matters here. Update your devices to 20.24353.0 or later first, and only then set the key, because earlier versions of Claude Desktop don't recognize `usageLimitRequestUrl`.